**Pre-flight checklist: before approving a configuration search**

The `hillclimb` command in the Claude API skill tries effort, model and prompt changes against your evaluation set to find a cheaper or better setup. It asks four questions, shows a plan, and holds all spending until you approve. Use that pause for the checks below. The reference figures come from Anthropic's two searches on tau2-bench retail on September 6, 2026, which used the earlier Claude Opus 5 and Claude Sonnet 5.

1. **Are some tasks held out?** Anthropic gave the search 57 of the 114 tasks and reported scores on the other 57, which it never read.
2. **How far do identical runs differ?** Claude Sonnet 5 at default effort passed between 42 and 47 of 57 across three runs with nothing changed.
3. **How many runs back each number?** Starting points and the confirmed configuration were three-run means. Kept steps had two runs, and other candidates one or two. Two can mislead: one accuracy edit on Claude Sonnet 5 went from 79.8% to 73.7% once it had three fresh runs, and was reverted.
4. **Is the search itself budgeted?** The first one cost $179 USD in evaluation runs and $228 USD in its own tokens. It moved the agent's token cost from $0.135 to $0.047 USD per task. At 10,000 conversations a month, counting only the agent's tokens, that is about $1,350 down to $470 USD.
5. **Can you accept an empty result?** The second search began at Claude Sonnet 5, default effort, with 79.5% at $0.062 USD. Effort at `low`, a keeper on Claude Opus 5, scored 77.2% here, below the 78.9% floor and short of the 15% cost gate. About 19 evaluation runs and $120 USD later, nothing had been kept.